Decode the Microsoft Entra token of an AKS pod that authenticates to the Claude API with Entra Workload Identity, and `sub` and `oid` turn out to hold the same identifier. The Anthropic federation rule, which decides which tokens may be exchanged, matches that identifier through `oid`. To obtain it without decoding anything, ask Azure for the user-assigned managed identity's Object (principal) ID:

```bash
az identity show --resource-group <RESOURCE_GROUP> \
  --name claude-inference-identity --query principalId -o tsv
```